**Briefing: what tres-report-analyzer examines in each report family**

In the GitHub repository anthropics/claude-plugins-community, the TRES Finance plugin for Claude Code includes tres-report-analyzer, a skill that turns TRES Finance XLSX exports into an automatic summary of anomalies, key metrics and action items. By its own description, it aims to spare users hours of manual spreadsheet review by surfacing anomalies, failed checks, large movements and key metrics. It sorts reports into five families.

**Reconciliation** covers Ledger Reconciliation, Asset Roll Forward and Cost Basis Roll Forward. The skill asks how many checks pass and fail in the check columns, which assets or wallets show the biggest discrepancies, what the slippage or gap totals, and whether one wallet, asset or platform recurs.

**Balances** covers Asset Balances, Historical Balance Format, V2, Archives and Balance Trends. The items are total portfolio value, top holdings by fiat value, zero or negative balances, unverified tokens and missing prices. Balance Trends adds the largest movers by absolute change.

**Transactions** covers Transaction Ledger, Realized Gains & Losses and Cost Breakdown. The skill reports the transaction count and date range, the largest transactions by fiat value, total realized gains or losses where applicable, the count for each classification, and unclassified transactions.

**Cost basis** covers Cost Basis Stack, Cost Basis Inventory and Cost Basis Roll Forward. Here it looks at total cost basis and unrealized gains, lots with the largest unrealized losses as tax-loss harvesting candidates, lot age, and impairment amounts if applicable.

**ERP** covers Pre-Sync and Post-Sync. The checks are ready versus misconfigured status, missing account mappings, failed syncs and their error patterns, and whether debits and credits balance.